The Gong plugin, available in Anthropic's plugin marketplace, teaches Claude how to call Gong's API. It is meant to be paired with the Gong connector in Claude Tag, which supplies the connection and credential. An admin adds the plugin on Claude Tag's **Skills and plugins** tab, found at claude.ai/admin-settings/claude-tag?access=plugins.